A dataset whose records need facts pulled from the web can be enriched in bulk on Claude Platform. The same holds for a big pile of documents that must be compared with up-to-date sources, and for a folder of many files that each need analysis code run over them. All three are common uses of batch processing, which every server tool (a tool that Anthropic runs on Claude's behalf) supports.